`group_type` is an optional query parameter of `GET /v1/organizations/rate_limits`, the beta List Organization Rate Limits endpoint in the Claude API. It narrows the returned entries to one type of rate-limit group, where a group is a model family or an API-surface category. Six values are accepted: `"batch"`, `"files"`, `"model_group"`, `"skills"`, `"token_count"` and `"web_search"`. This request keeps only the entries of type `batch`:

```bash
curl "https://api.anthropic.com/v1/organizations/rate_limits?group_type=batch" \
    -H 'anthropic-version: 2026-10-21' \
    -H "Authorization: Bearer $ANTHROPIC_API_KEY"
```